A clinical development lead has read too many modelling write-ups in which a Greek letter or a scenario nickname made sense only to whoever built the simulation. He asks whether reports from Anthropic's Clinical Trial Forecast skill guard against this. The skill builds a Monte Carlo simulation to estimate a trial's probability of success, and its copy-editing prompt bans that model's "own private vocabulary" from the report text.

Three kinds of item fall under the ban: parameter ids, symbols (θ, K, W, R), and labels the model gave a component or a scenario. In their place, Claude, as copy editor, is told to say what the thing is. For a scenario, it must also say what the scenario assumes, so the lead reads the assumption itself rather than a label.